Marco maintains a support agent that queries a vendor's ticketing system. Each lookup returns long records stuffed with fields that the agent never uses, and he cannot change the vendor's service. He has been thinking about writing a trimming wrapper by hand for every endpoint.

With regular tool calling on the Claude API, a large tool result goes back into the model's context and counts as input tokens. Programmatic Tool Calling (PTC) addresses this problem. Claude writes code that runs in the Code Execution environment, calls the tools from that code, and removes irrelevant data before it enters the context window, for example by grepping for key information within large and noisy files.

PTC helps with third-party APIs and tools like Marco's that a developer may be unable to modify directly. The Claude Cookbook's PTC tutorial demonstrates it in Python 3.11 or higher with Anthropic Python SDK >= 0.72.